An implant, a life-support device or a device with substantial diagnostic or therapeutic importance requires a full IDE (investigational device exemption): approval from both FDA and the IRB, investigational labeling, safety reports and annual reports to FDA. A device falling outside those criteria can use an abbreviated IDE approved by the IRB alone, and FDA may still audit it. These are the Significant Risk and Non-Significant Risk categories under 21 CFR 812, as Anthropic's clinical-trial-protocol skill (anthropics/healthcare) presents them for protocol Section 10.6, "Safety Oversight."